Before Claude can run code on an uploaded CSV through the Anthropic API, the user message has to point the code execution tool at that file. The Claude Academy course Building with the Claude API shows this in Python, using its own helper functions `upload` and `add_user_message`:

```python
file_metadata = upload('streaming.csv')
messages = []
add_user_message(
    messages,
    [
        {"type": "text", "text": "Run a detailed analysis to determine major drivers of churn."},
        {"type": "container_upload", "file_id": file_metadata.id},
    ],
)
```

The second item, holding the Files API file ID, is the container upload block.